# Where PHI must not go: workspace rules when Covered Models are in use

Covered Models, such as Claude Opus 5.6 and Claude Fable 5.2, require 30-day data retention unless an organization qualifies to use them with zero data retention (ZDR). Two of the ways to unlock them on the Claude API carry a restriction on protected health information (PHI). These rules apply to any organization whose workload includes PHI.

**Rule 1: a workspace that uses EFS takes no PHI.** Enterprise Frontier Safeguards (EFS) lets a qualifying organization run Covered Models under EFS ZDR, which is in beta. The absence of 30-day retention doesn't make such a workspace suitable for PHI.

**Rule 2: a 30-day workspace takes no PHI when the BAA depends on ZDR.** An organization on Legacy ZDR can open the Claude Console Data retention page (`platform.claude.com/data-controls/retention`), pick a workspace from the dropdown at the top, and choose **Standard data retention**. Some organizations, including those approved for EFS, see this option as **Anthropic managed**. If the Business Associate Agreement (BAA) covers PHI only when ZDR is used, keep PHI out of that workspace.

**Rule 3: the combination needs its own organization.** To use PHI with a model that requires 30-day retention, ask Anthropic support or the account team about a separate HIPAA-ready organization. Hold back PHI until they confirm that it's ready.

**Rule 4: working requests settle nothing.** A request can succeed without being covered. The signed BAA is the official authority on covered features. Check it, the HIPAA Implementation Guide (`trust.anthropic.com/resources`) and the feature eligibility table before PHI goes through a feature, and review the PHI handling guidelines, since some features restrict where PHI can appear.